The Rust SDK for the Claude API supports the `thread` request parameter but has no thread helper. That parameter turns on message threads, a beta Messages API feature that keeps a conversation on the server for a short time. Without a helper, Rust code sets `thread` to a create or continue value itself, keeps the conversation, and replays it in a new create request when the API returns `thread_not_found`.